**Our nightly job blasts thousands of Claude Messages API calls at midnight and dies with `ramp_limit_exceeded`. What should we change?**

That error code means a ramp limit stopped you: your organization's token usage on the model grew too quickly. When the 429 arrives, read the `retry-after` header and wait at least that many seconds before trying again. Next, settle at a traffic level where requests go through, and raise it by no more than one step per minute. The step is the amount you're allowed above your recent per-minute peak, and the error message usually states it.

The lasting fix is in the job's design. Scheduled and bulk work should begin at a low rate and space its requests evenly instead of releasing everything at the same moment.